An allow/deny prompt for tool calls and a set of keybindings are features of the interactive session viewer in the Anthropic CLI (`ant`). A second form exists as well: a local viewer, subject to URL and lifetime rules, which is selected with the `--web` flag. Both ways of viewing a Claude Platform session come from one beta-prefixed command:

```
ant beta:sessions connect
```